**Aren't all the add-ins covered at the same maturity level?**

*A colleague said the Compliance API session endpoints are stable, so I assumed our Google Sheets add-in sessions are as settled as the Microsoft 365 ones.*

Stability depends on the product that the session came from. The local and remote session endpoints, which return session transcripts, are stable for three products: Cowork, Claude Code, and Claude for Microsoft 365. Beta coverage applies to Claude Science, Claude in Chrome, Claude Tag, the new projects experience, and the Claude add-ins for Google Docs, Google Sheets, and Google Slides. Your colleague is right about Microsoft 365 sessions, but the Sheets add-in sits in the beta group.